`LinuxSandboxProfileError` is the error that Anthropic Sandbox Runtime (srt) throws for its Linux wrap-time profile refusals. It is exported from the package root and carries a `LinuxSandboxProfileErrorCode` on `.code`, which callers should branch on instead of the message text. Most codes say the configuration expands to a profile this host cannot run. The codes `command_too_long` and `nul_in_path` are exceptions, since they also fire on what the embedding program passed in.

```ts
import { LinuxSandboxProfileError } from '@anthropic-ai/sandbox-runtime'

function mayComeFromCallerInput(error: LinuxSandboxProfileError) {
  return error.code === 'command_too_long' || error.code === 'nul_in_path'
}
```